A backend developer at a legal-drafting startup runs long conversations through the Claude Messages API. Some requests take noticeably longer than others, and she suspects that the API is shrinking the context partway through them.

OpenTelemetry tracing for the Claude API can confirm this. A span is one timed step in a trace, and when the API compacts the context, it emits an `anthropic.compaction` span of kind `INTERNAL`. The source of this span is the API, and it covers Messages API requests and Managed Agents sessions.

She should look directly under the slow request. For a Messages API request, the parent is that request's `anthropic.messages.create` span. In a Managed Agents session, the parent is the `anthropic.session.turn` span of the turn in which the API compacts the context.